**Q: .NET developer here. What is the package for calling Claude from C#, and which namespaces do I import?**

The Anthropic C# SDK ships as a package named `Anthropic`. The Claude API quickstart creates a console project and adds the package to it:

```bash
dotnet new console -n ClaudeQuickstart
cd ClaudeQuickstart
dotnet add package Anthropic
```

It then replaces the contents of `Program.cs`, starting with two `using` directives and the client:

```csharp
using Anthropic;
using Anthropic.Models.Messages;

var client = new AnthropicClient();
```

Once your request code follows those lines, `dotnet run` starts the program. `AnthropicClient` is constructed without arguments here because the SDK reads `ANTHROPIC_API_KEY`, or uses the credentials from the `ant` CLI's `ant auth login` when that variable is unset.